**`claude-code` and `claude-code@latest` Homebrew casks**

`claude-code` and `claude-code@latest` are the two Homebrew casks for Claude Code, and the cask you install decides your release channel. `claude-code` follows the stable channel, while `claude-code@latest` follows the latest channel. The `autoUpdatesChannel` setting doesn't make this choice for Homebrew. Linux package manager installs work in a similar way: with apt, dnf or apk, the repository you install from determines the channel instead of the setting.